Controlling the geography of a Claude workload means answering two questions. Where should the model run for a given request? Where should stored data sit, and where should endpoint work like code execution or image transcoding happen? Claude Platform handles the first with inference geo, chosen per request, and the second with workspace geo, chosen at the workspace level. The two settings operate independently, and together they form the stable feature called data residency.